`platform.claude.com` serves the browser sign-in page for Claude Desktop on third-party (3P) when the Claude API is the inference provider. The app contacts this host only when neither a static key nor a credential helper is configured. Allowing it is not enough for browser sign-in to work: the **Sign in with Claude Console** flow needs additional hosts, such as `hcaptcha.com` and `challenges.cloudflare.com`. The in-app **Egress** list, which computes an allowlist from the current settings, can leave those hosts out, so administrators add them to the perimeter firewall separately.